Nuro is a physical AI company developing universal Level 4 autonomous driving technology. It adopted Claude Code in late 2025, and by March Claude Code was the most popular agentic coding tool at the company. Anthropic reported this in "Running auto mode in production," its August 7, 2026 article on how Nuro, Gusto and Garner Health use Claude Code's auto mode.